**Q: Once I finish the Legal Builder Hub interview, does the whole recommended pack get installed automatically?**

No. The legal-builder-hub cold-start-interview skill tells Claude not to install anything without a yes from you. After matching your practice profile to a starter pack (the skills recommended for first install), Claude is instructed to show the SKILL.md description of each recommended skill and let you pick. Only the skills you choose are installed and recorded in your profile's installed list.

The plugin's README explains why this matters: installed community skills run with your access to client data, matter files and your team's playbook, so the hub treats every install and every update as a trust decision.